Months after a trial run, a systems administrator at a pharmacy chain switches the Slack assistant off for the whole company, yet it keeps answering in one old pilot channel.

With Claude Tag, the Claude app that works in Slack channels, turning Claude off by default means going to **Claude's access > Channels > Slack** and turning off the **Respond in all channels** switch at the top of the **General** tab. A workspace's or channel's own **Enable Claude Tag** setting takes precedence over that **Slack** page, so the channel switched on during the pilot stayed active.

To fix it, she opens the **Channels** tab at `claude.ai/admin-settings/claude-tag`, opens the page of each workspace and channel that has its own setting, and clicks **Use inherited setting** under its switch. Changing these switches takes an Owner or a Claude Tag admin, and per-channel control needs an Enterprise plan.